Before planning an integration around Enterprise-only features of the Claude Admin API, check three things. First, the organization must be Claude Enterprise (claude.ai), because Claude Console organizations are shut out of these features. Second, some of them are in beta, namely project tags and Claude Tag. Third, an organization with HIPAA readiness enabled cannot use Claude Academy enrollments. The Enterprise-only set these checks concern is plugins, project tags, Claude Tag, Claude Academy enrollments and spend limits.